**Is client-side matching on `claude_project_id` the same as the project filter?**

*Q: To dodge the `project_ids[]` errors in the Claude Compliance API, I plan to always list every remote session and filter in my own code. Same result, right?*

Not quite. When you call `GET /v1/compliance/apps/sessions/remote` without `project_ids[]`, the list leaves out some sessions. Matching on each session's `claude_project_id` only finds what that list returned, so it is not a full replacement for the filter.

Local matching is the fix for a classic project ID, which the filter rejects because it takes only projects in the new projects experience. It is also one fix when the named projects together exceed 5,000 sessions, and sending fewer projects is the other. In those cases, expect that the result may be missing sessions.